Suppose a contributor proposes altering `notifications/tools/list_changed` or `notifications/resources/updated`, two existing notification primitives in the Model Context Protocol (MCP), in a way unrelated to servers proactively initiating delivery. Another contributor suggests a general-purpose pub/sub system that exceeds the needs of the protocol. Neither proposal fits the charter of the MCP Tasks and Events Working Group, which lists both as out of scope.